**Why a dropdown is a poor fit inside Claude**

Menus and dropdowns cause trouble when they are placed in an interface embedded in a Claude conversation. They clash with the container that the host provides, and people on mobile find them more difficult to operate. A developer who needs users to pick among options should therefore show those options openly, using inline tabs, toggle chips, or segmented buttons. For MCP Apps in Claude, this guideline is named "Prefer visible controls over hidden menus."